**Git work that has to leave the sandbox**

Some Git operations don't complete while Claude Code's Bash sandboxing confines Claude's shell commands. Making the commit outside the sandbox resolves `gpg: signing failed: No secret key`. Running the command outside Claude Code handles `could not lock config file .git/config`, and finishing the job outside Claude Code handles `unable to unlink old`. A restart from the repository root is the answer to `Unable to create '…/index.lock'`.